**I want a morning digest of commits and open issues from the Claude Code GitHub Action. Don't I always need `actions/checkout`?**

Not for this job. If you allow two GitHub MCP tools, Claude reads commits and issues through the GitHub API, so the checkout step can be left out. This workflow runs at 09:00 UTC every day:

```yaml
name: Daily Report
on:
  schedule:
    - cron: "0 9 * * *"
jobs:
  report:
    runs-on: ubuntu-latest
    permissions:
      contents: read
      issues: read
      id-token: write
    steps:
      - uses: anthropics/claude-code-action@v1
        with:
          anthropic_api_key: ${{ secrets.ANTHROPIC_API_KEY }}
          prompt: "Generate a summary of yesterday's commits and open issues in ${{ github.repository }}"
          claude_args: |
            --model claude-opus-5-5
            --allowedTools "mcp__github__list_commits,mcp__github__list_issues"
```

GitHub runs it only from the default branch, and in a public repository it disables the schedule after 60 days without activity.